An apartment-leasing chatbot should offer tour scheduling only after a prospect picks a unit. The scheduling tool's schema has been settled since launch, yet the developer pastes it into the conversation at the moment it is wanted.

Claude Platform's guidance for the Messages API is to declare known tools up front. Put `schedule_tour` in `tools` with `defer_loading: true`, which withholds it from `claude-opus-5-6`, and surface it later by name:

```json
{
  "role": "system",
  "content": [{
    "type": "tool_addition",
    "tool": { "type": "tool_reference", "name": "schedule_tour" }
  }]
}
```

Reserve `tool_definition`, which carries a full definition inside the message, for tools that are unknown at the first request or that change afterward. Leave at least one non-deferred tool in `tools`. Both styles work under the beta header `inline-tools-2026-09-15`, accepted on the Claude API, Claude Platform on AWS, Claude Models on Google Cloud (Anthropic managed) and Microsoft Foundry.